Consultant Rui copied a member lookup from one client's Terraform project into another's. The first client has a Console organization with Anthropic, and the second has a Claude Enterprise organization. His filter asks for `admin`, and he needs to know whether that still fits.

It does not. In the `anthropic_organization_user` data source of the Anthropic Terraform provider, which is in public beta, the values that `find_one_by.roles` accepts depend on the organization type. Console and API organizations accept `user`, `developer`, `billing`, `admin` and `claude_code_user`. Claude Enterprise organizations accept `user`, `owner`, `primary_owner`, `membership_admin` and `managed`. Only `user` appears in both lists. For the Enterprise client, Rui picks from the second list:

```hcl
data "anthropic_organization_user" "lead" {
  find_one_by = {
    email = var.lead_email
    roles = ["owner", "membership_admin"]
  }
}
```